A monthly workload of 20 million input tokens and 4 million output tokens costs $200 at the base prices of the legacy Claude Opus 4.6, which are $5 per million input tokens and $25 per million output tokens. The same token counts at $4 and $20 per million come to $160. Those lower rates belong to Claude Opus 5.6, the current Opus model and the recommended destination for a migration away from Claude Opus 4.6.